**Q: I pinned a connector in Claude on the web, then opened Claude Desktop and it was gone. Shouldn't pins follow my account?**

Pins for interactive connectors are saved per browser, so one added on the web doesn't appear in Claude Desktop. To pin, hover over your library in the sidebar, click "+" and select "Pin to sidebar."

A few limits apply. Some Free accounts don't have the "+," and health and banking apps can't be pinned yet. Pinning from Claude's navigation is also still rolling out on the web and in Claude Desktop to accounts with the new Claude experience, and it isn't available on Claude Mobile yet.